Marisol builds a tutoring tool on Google Cloud's Vertex AI, where Claude answers multi-step logic puzzles for students. Some answers look surprising, and she cannot tell how Claude arrived at them. She wants the model to work through a hard puzzle before replying, and she wants to see that work.

Extended thinking fits both needs. It is Claude's advanced reasoning feature, and it gives the model time to think through complex problems before generating a response. With it enabled, Claude produces a visible thinking process that Marisol can examine to understand how the model approached each query. She turns it on by adding a `thinking` configuration to the API parameters of her request. The feature has two trade-offs for her tool: every token generated while thinking is charged, and responses take longer to arrive.